**Q: When one Claude Managed Agents agent points at another in its multiagent setup, how do I lock it to a version? And how would it refer to itself?**

Use an agent reference object with `version`. In the `multiagent` configuration of the beta Create Agent endpoint (POST `/v1/agents`, `anthropic-beta: managed-agents-2026-04-01`), it looks like this:

```json
{"type": "agent", "id": "<agent ID>", "version": 3}
```

The `id` is 1 to 128 characters. The `version` is optional and has to be 1 or higher; without it, the latest version is used.

For self-reference, send `{"type": "self"}`. This sentinel means the agent that owns the configuration, and the server resolves it to a concrete agent reference, so you supply no ID.